Before asking Claude for a shoulder mobility routine in Apple Notes, Marcus, a retired carpenter, wants to know what he must switch on and what he can leave off.

One thing is required: the "Read and Write Apple Notes" desktop extension. It runs in the Claude desktop app on a Mac and is what lets Claude save the routine into Apple Notes. Marcus connects it in Settings > Connectors > Browse connectors > Desktop extensions.

Web Search is optional. Turning it on lets Claude browse online for recent information, such as current exercise guidance and physical therapy best practices. Because Marcus wants his routine to draw on up-to-date recommendations, he enables Web Search as well. He still plans to show the result to his doctor or physical therapist first, since Claude's research does not replace medical advice.